**I'm new to Windows terminals. The Claude Code file exists on my PC, but how do I see in PowerShell whether Windows knows where to look for it?**

What you want to inspect is PATH, the list of directories your shell searches when you type a program's name. Run this in Windows PowerShell to split PATH into its entries and filter for the Claude Code install folder:

```powershell
$env:PATH -split ';' | Select-String '\.local\\bin'
```

A line like `C:\Users\you\.local\bin` tells you the folder is already in PATH, and you can move on to checking for conflicting Claude Code installations. If the command prints nothing, the folder is missing and you need to add it to your User PATH.